# Practice problems: picking and configuring a file store for self-hosted Claude Managed Agents

A file store is where a self-hosted Claude Managed Agents server keeps file contents for the Files API, which is in preview.

**1. A freshly installed server has no `files` configuration. Can clients upload?**
No. The Files API remains off until the operator provides a store.

**2. The servers are spread over several hosts. Is `backend: directory` suitable?**
It is not, because a directory serves only servers on one host. Use a bucket, with `backend` set to `s3`, `gcs` or `azure`.

**3. For a Kubernetes deployment, a teammate offers an existing bucket that holds build artifacts and archives old objects. What is wrong?**
Two things. The bucket should hold nothing else, and it should have no rules that delete, archive or lock objects. It should also be private.

**4. The server's workload identity on AWS may get, put, delete and list objects in a bucket owned by another account. What needs fixing?**
Permission to abort multipart uploads is missing, and the bucket belongs in the same account as the server's identity. The `store` value is `{backend: s3, s3: {bucket: <bucket>, region: <region>}}`.

**5. What are the equivalents on Google Cloud Storage?**
The workload identity receives the Storage Object User role, and `store` becomes `{backend: gcs, gcs: {bucket: <bucket>}}`.

**6. After the values change is applied, this command prints nothing. What comes next?**

```bash
kubectl -n cma-server logs -l anthropic.com/role=server --tail=-1 | grep 'file store'
```

The command shows the result of the store test that each server runs at startup. With neither a success line nor a failure line present, read the logs to check that the server started.